A freelance developer named Ines left a script running on her laptop overnight to have Claude Code tidy a client's repository. She closed the lid on the train home, and by morning nothing had happened.

Her fix is a cloud scheduled task in Claude Code (formerly a routine), a saved prompt with repositories and connectors that runs automatically. These tasks execute on Anthropic-managed cloud infrastructure, not on her machine, so they keep working when her laptop is closed. For an organization with a self-hosted environment, a task routed there executes in that environment instead. Ines can create the task at claude.ai/code/routines or from the CLI with `/schedule`. Cloud scheduled tasks in Claude Code are in research preview and are available on Pro, Max, Ultra, Team, and Enterprise plans.